The QuickBooks sales-by-customer summary has a duplication trap, according to the data-sources reference of the growth-pulse skill in Anthropic's Small Business plugin. Whenever sub-customers or jobs exist, the report emits a parent summary row and a separate total row for the same customer. Both rows carry the same amount, and the report's own top-customer list contains both. The skill says to filter out rows whose metadata type marks them as a total before ranking customers or computing concentration. Otherwise one customer occupies two ranking slots and the concentration figure is inflated.